Anders has just accepted the invitation to his shipping company's new Claude Enterprise organization. He starts adjusting options for Claude Desktop, but none of those pages will save. He hasn't yet told the app where to send model requests.

In the Enterprise Admin Console, the Anthropic-hosted manager for Claude Desktop 3P, the connection comes first, and the other settings pages can be saved only after a connection is saved. With the Owner or Primary Owner role, Anders does this:

1. Sign in at claude.ai and switch to the new organization.
2. Go to **Organization settings > Desktop 3P > Connection**.
3. Choose the inference provider, the service that answers model requests, and how users authenticate to it.
4. Click **Save changes**.

If the company already has a Claude Desktop configuration file, he can import it instead. Once the connection is saved, he returns to the other settings pages.